**Same-named plugins from two marketplaces in Claude Code**

A plugin's manifest name is the `name` value in its manifest. Two Claude Code plugins that come from different marketplaces can carry the same manifest name, and you can install and enable both. The `/plugin` panel then lists each of them as enabled. That status doesn't cover hooks: Claude Code leaves out the hooks of one of the two copies. An enabled row in `/plugin` is therefore no proof that a copy's hooks are running when another enabled plugin shares its name.